Start, Build and Scale are the Claude API usage tiers, and rate limits, which affect how many requests you can make, vary among them. The Start tier has entry-level limits for getting started. The Build tier raises those limits for growing applications. The Scale tier has the highest standard limits and is meant for production workloads. Anything beyond Scale is arranged by contacting Anthropic's sales team.